**What structured outputs takes from the developer**

With structured outputs, a Claude Platform feature, the developer gives a JSON schema and Claude's response follows it. A JSON schema is a description of the shape that a JSON value should have. A developer who classifies support tickets could give a schema describing a category and a priority, and the response from Claude would then be made to follow that layout.